**Java dev. Examples for listing session resources in Claude Managed Agents show `client.beta.sessions...` with no parentheses. What's my version? PHP, Rust and shell too, please.**

In Java every step of the chain is a method call, and Rust is written the same way. Here are the forms for listing the resources of a Claude Managed Agents session (beta):

- Java and Rust: `client.beta().sessions().resources().list()`
- PHP: `$client->beta->sessions->resources->list()`
- CLI: `ant beta:sessions:resources list`

PHP uses arrows and puts parentheses only on `list()`. The CLI joins the names with colons and takes `list` as a separate word. All of these correspond to `GET /v1/sessions/{session_id}/resources`, which gives you the ID of each resource, including any mounted GitHub repository.